A developer at a company that makes a recipe-planning app keeps a spreadsheet where each backend service logs its own token counts. The finance lead wants to know which model and which workspace drive the bill, and the spreadsheet never adds up.

Claude Platform already records this history. The Usage and Cost Analytics API, which is in beta, has two endpoints:

- `GET /v1/organizations/analytics/usage` returns token and request counts.
- `GET /v1/organizations/analytics/cost` returns cost in USD.

Both report the organization's history by dimensions such as `model`, `workspace_id`, `api_key_id`, `service_tier`, `product` and `actor`. To answer the finance question, the developer queries the cost endpoint with `group_by[]` set to `model` and `workspace_id`. To see which API key sends the most traffic, the developer queries the usage endpoint grouped by `api_key_id`. The per-service logging is no longer needed for either question.